**An old detail that came back after a wipe**

A museum curator wiped Claude's notes about him, turned note-keeping back on a week later, and continued an old task. A preference he thought was erased showed up in a new note.

This can follow **Reset memory** in Claude Desktop on third-party (3P), the option in version 7.37095.0 or later that turns memory off and deletes Claude's notes on the device. Sessions started before the reset keep what Claude already read from the deleted notes, and Claude can save it again once memory is back on.

Older versions add further gaps. Before Claude Desktop 20.24353.0, a turn that is under way can save a new note until it ends. Before 19.9903.0, Claude can also save new notes when a user continues those earlier sessions.